"Where do I even begin?" asks the owner of a catering company whose event bookings keep stalling between the first phone call and the signed quote. She wants an order of work, not a pile of tips. The process-optimization skill in Anthropic's Operations plugin (GitHub repository anthropics/knowledge-work-plugins) gives Claude a four-step analysis framework for this kind of question:

1. **Map Current State**: document how the process runs today.
2. **Identify Waste**: look for waiting, rework, handoffs, over-processing and manual work.
3. **Design Future State**: remove, automate, reduce or parallelize steps.
4. **Measure Impact**: consider time, errors, cost and employee satisfaction.

For her bookings, the framework starts with recording each step from call to quote. It then moves to the waste in those steps, a redesigned booking process, and the impact of the change.